**How can I pull a list of which models are switched on for our organization, plus any cap on effort?**

Use the `model_access` setting from the Compliance API's `GET /v1/compliance/organizations/{organization_id}/settings`. It holds the organization-wide access setting for every model that is publicly available without separate approval. Entries have three fields:

- `api_name`: the model.
- `enabled`: whether the organization has that model turned on.
- `max_effort_level`: the organization-wide effort limit for the model, one of `low`, `medium`, `high`, `xhigh` or `max`, or null if no limit is set.

An individual member's access also depends on custom roles, redeemed offers, and efficient mode and the model router in unified Chat and Cowork.